An approved user profile ID is what Anthropic can require on requests after Enterprise Frontier Safeguards (EFS) is on in a Claude Platform workspace carrying customers' traffic; requests without one can be refused. Preparing an existing workspace with traffic therefore takes three tasks, all finished before EFS is turned on: get user profiles approved for the workspace's customers, send those IDs, and move any other traffic out of the workspace.